Work that stretches over a long agentic run, knowledge work, tasks involving vision, and tasks that rely on memory are the four areas where Claude Opus 4.8 is particularly strong. Projects of those kinds that currently run on Claude Opus 4.7 can carry their prompts across unchanged, and the newer model handles them well.